A logistics team runs a route-planning assistant on Claude Opus 4.7 and notices that no reasoning ever takes place before the answer. Their Messages API requests have no `thinking` field, and on Claude Opus 4.8, Opus 4.7, Opus 4.6 and Sonnet 4.6 that means thinking is off. To turn it on, the request asks for adaptive thinking, where Claude determines whether and how much to think:

```json
{"thinking": {"type": "adaptive"}}
```

All four models accept `"adaptive"`, and all four accept `"disabled"` for an explicit off setting.

They split on `"enabled"`, the extended thinking type with a token budget. Claude Opus 4.8 and Opus 4.7 return a 400 error for it, so copying an older budget-based snippet would break the route planner. Claude Opus 4.6 and Sonnet 4.6 still accept `"enabled"`, but it is deprecated, and `"adaptive"` is the one to use.